**Calling ListMemoryVersions with a filter**

ListMemoryVersions is the Claude Managed Agents (beta) operation at `GET /v1/memory_stores/{memory_store_id}/memory_versions`. It returns a store's memory versions (immutable per-mutation snapshots) ordered newest-first. The available filters are `memory_id`, `operation`, `session_id`, `api_key_id`, `created_at_gte` and `created_at_lte`. This request keeps only deletions:

```http
GET /v1/memory_stores/{memory_store_id}/memory_versions?operation=deleted
anthropic-version: 2026-10-21
anthropic-beta: agent-memory-2026-07-22
x-api-key: <key>
```

Memory store requests take `agent-memory-2026-07-22`; adding `managed-agents-2026-04-01` alongside it returns a 400.